Claude Tag, which people use by tagging Claude in from Slack, gives every task a thread of its own. That thread closes when someone is able to confirm the work is done, so each task needs a verifiable end state. When a task lacks one, Claude produces an open-ended report instead of a finished result, and the thread remains open while the requester decides what to do with the report.